**Q: Updating our typed response models for Claude telemetry destinations before we drop the beta header. How many fields change?**

Four. Once a request no longer sends `anthropic-beta: telemetry-destinations-2026-08-11`, three health fields gain a `traces` level and one delete field is renamed:

- `delivery_health.last_error` becomes `delivery_health.traces.last_error`.
- `delivery_health.last_success_at` becomes `delivery_health.traces.last_success_at`.
- `delivery_health.last_error_at` becomes `delivery_health.traces.last_error_at`.
- In the response to a delete request, `id` becomes `telemetry_destination_id`.

Requests that still carry the header continue to work and return the beta names, so change your models together with the header. A telemetry destination is the OTLP endpoint configuration that receives OpenTelemetry spans from the Claude API.